**I base64-encoded my PDF before handing it to `DocumentBlockParam::from_pdf_bytes`. Was that step necessary?**

No, remove it. Anthropic's beta Rust SDK for the Claude API performs the base64 encoding of PDFs and images on its own, so pass the file's bytes: `DocumentBlockParam::from_pdf_bytes(bytes)`.

Images follow the same pattern, with the media type as a second argument: `ImageBlockParam::from_bytes(bytes, Base64ImageSourceMediaType::Png)`. To send a picture together with a question in one user turn, place both blocks in an array and call `.into()` on the image block:

```rust
let turn = MessageParam::user([
    ImageBlockParam::from_bytes(bytes, Base64ImageSourceMediaType::Png).into(),
    ContentBlockParam::text("What does this road sign say?"),
]);
```

That message then goes into the request like any text-only user turn.